A model-specific later date is the exception to the normal deadline for setting up zero data retention (ZDR) for end customers, a company's own customers. Normally, a company completes the setup steps before it offers an end customer ZDR on the covered Claude models. When Anthropic has given the company a later date for a specific model, the steps for that model are due by that date instead. The company might still need to accept the terms before the date arrives.